**Design note: where startup time goes in the Claude Agent SDK for TypeScript**

An app built on the Claude Agent SDK for TypeScript spends time on startup in several places, and releases 0.3.281 to 0.3.284 touched four of them.

*The bundle.* Version 0.3.282 added `@anthropic-ai/claude-agent-sdk/core`, a smaller entry point meant for apps that bundle the SDK. It covers query, the MCP tool helpers, session mutations and `resolveSettings`. It relies on the zod and MCP SDK packages that the app has installed.

*The process.* The same release introduced `prewarm()` and `SpareProcess.claim()`, both in alpha. Together they let a host start a Claude Code process before it knows which session will use it, then bind that process to a folder and its per-session options later.

*In-process MCP servers.* These are servers built with `createSdkMcpServer`. Version 0.3.281 sped up `query()` sessions that use them by running their handshake inside the SDK. As a consequence, `initialize` may wait up to 250 ms for them.

*Servers still connecting at the first turn.* The variable `CLAUDE_CODE_MCP_STARTUP_WAIT_MS`, passed through `env`, bounds the first turn's wait for connecting MCP servers, and `0` disables it:

```ts
env: { CLAUDE_CODE_MCP_STARTUP_WAIT_MS: '0' }
```

Version 0.3.284 made an exception. A server named in `allowedTools` or by an `mcp_tool` hook is still awaited for up to 2 seconds on the first turn, even when the variable is `0`. A latency budget for such a session should therefore allow for those 2 seconds.